**`EnvironmentWorker.run()` and `ant beta:worker poll`: automatic secret handling**

`EnvironmentWorker` with `run()` (`Run()` in Go) is a self-hosted worker for Claude Managed Agents (beta) that claims sessions from the work queue and runs them in the same process. The `ant` CLI command `ant beta:worker poll` works the same way when it runs without `--on-work`. Both pass along the work item's secret themselves, which is the per-session credential that Anthropic can attach to a claimed item. You write no forwarding code for them. Forwarding becomes your job only when your own code sits between the claim and the worker.